Because her company buys everything through Google Cloud, a developer is building a craft beer trends report on Claude Models on Google Cloud (Google managed). She wants searches confined to brewing trade publications and has sketched the design as a Managed Agents agent.

Web domain restrictions fit the goal, but the API choice needs another look. On Claude Models on Google Cloud (Google managed), and likewise on Microsoft Foundry, the feature is listed only for the Messages API, where it is Available for all models. Managed Agents support is not listed for those two platforms.

She therefore sets `allowed_domains`, the list of the only hosts a tool can reach, on the `web_search` or `web_fetch` tool in her Messages API request. The similarly named Claude Models on Google Cloud (Anthropic managed) is a different platform: there, Managed Agents support is in Beta, as it is on the Claude API and Claude Platform on AWS.